Readable subtitles, accessibility, the visibility of disclosures and synchronized proof all figure in the caption and text-overlay plans that one skill writes for user-generated content (UGC) video ads. According to the Claude marketplace listing for the instruction-only plugin UGC Video Ads Skills - Automations.app, the skill that writes these plans is `ugc-caption-overlays`.